The Claude API restrictions for `limited` cloud sandboxes are part of Claude Managed Agents, which is in beta under the header `managed-agents-2026-04-01`. They apply to calls that code inside such a sandbox makes to the Claude API, and they make certain calls fail with status 400, 403 or 404. Validating an `mcp_oauth` vault credential fails with 400, creating or updating a vault fails with 403, and file uploads or downloads can fail with 404. The general fix is to move the failing call out of the sandbox.